During a weekend prototype of a comic-book collection tracker, the developer typed the shortest tool list that would work and was surprised it was accepted at all:

```python
tools = [{"type": "agent_toolset_20260401"}]
```

Claude Managed Agents (beta) accepts this Python entry because `default_config`, the block that carries a toolset-wide permission policy, is optional. Leaving it out enables the agent toolset under the default policy, `always_allow`, so calls run without a check.

The same entry means something else on Amazon Bedrock. A toolset sent there with no permission policy gets `auto`, where the server allows, denies, or asks about each call, or `always_ask` where `auto` isn't available.

If the developer wants each call held for approval, the entry needs `"default_config": {"permission_policy": {"type": "always_ask"}}`.